A session launched on a cron schedule in Claude Managed Agents (beta) has paused with `budget_reached`. That means the list cost of this one session hit the cap that it got from its scheduled deployment. The cap was written in the same form a session budget uses, for example `{"type": "limit", "max_list_cost": {"amount": "2000", "currency": "USD"}}`, where "2000" counts cents and equals $20. It lives in the deployment's `budget` field, spelled `Budget` in the C# and Go SDKs and settable on create as well as on update.